A birdwatching trip planner lets Claude run server tools before drafting an itinerary. Sometimes the refusal arrives after those tools have finished and some text is written. The app then sends the original question to another model along with the refusal's token, starting from nothing.

Under fallback credit, a Messages API beta that cuts the cost of such retries, starting over doesn't work here. If server tools have run and the refusal's `fallback_has_prefill_claim` is `true`, `fallback_credit_token` works only on a retry that continues the partial response.

To continue, add the refused `content` as one assistant message at the end of `messages`. Leave out tool calls that have no result, then trim trailing whitespace. The fallback model picks up from there, and the finished server tools don't run again. Any retry that doesn't continue the response can run those tools a second time and bill them again.